**Right now everyone on my team shares the server API key for our self-hosted Claude Managed Agents server. Is there a way for people to work from the command line as themselves?**

Yes. With single sign-on configured, developers can log in from a terminal through your OpenID Connect (OIDC) identity provider and then run the `ant` CLI under their own identity. The work is split in four steps.

The administrator handles the first two: registering an application in the identity provider, and adding that application to the provider's issuer entry, which lives under `auth.issuers` in the server's settings file.

Each developer handles the last two: logging in with `cma-server-admin login`, and pointing `ant` at the server by setting `ANTHROPIC_BASE_URL`. The server API key continues to work as an administrator credential.